# Four moments to stop before typing `yes` in Terraform

These stop conditions apply when you use Terraform (1.5 or later, AWS provider 5 or 6) to create Amazon S3 resources for customer-owned storage in Enterprise Frontier Safeguards (EFS), which is in beta on Claude Platform. The file comes from the Claude Console's **Connect storage** dialog.

**The folder belongs to a working setup with fixed role names.** The dialog's file for a new bucket creates seven IAM roles. If the folder manages roles with fixed names such as `anthropic-efs-ingest`, applying a seven-role file deletes them and cuts off Anthropic's access. A fixed-name setup that passed **Test setup** stays as it is, along with its storage destination.

**The file, folder, account or region is off.** A new bucket takes only the dialog's file, unedited, in an empty folder, since Terraform loads every `.tf` file present. Confirm the account first:

```bash
aws sts get-caller-identity
```

Then use the dialog's prefilled commands. The region is the one you entered in the dialog, whatever the file's header names. If you already ran an earlier fixed-name file, look up the troubleshooting entry "Test setup says that Anthropic could not assume the verify role".

**The first plan destroys something.** Stop there. Read the plan on every later apply as well.

**The state is gone.** With no backend block in the file, Terraform stores state in the folder, so keep the entire folder with `terraform.tfstate`, `.terraform/` and `.terraform.lock.hcl`. Without the state, the next apply fails at the bucket. Restore the state, or run `terraform import` for the resources.